Users on a Claude for Government Windows fleet can be prompted to install Git when Claude Desktop is older than version 2.9939.2, since every Code session on those versions depends on it. An administrator has two remedies: switch off **Code in Claude Desktop** under Product availability, or put Git on the devices of people who will use Code. From 2.9939.2 on, the dependency is narrower, and only hooks written for Bash and Code sessions that use a Git worktree call for Git for Windows.